Halfway through a two-hour crop yield model, an agriculture assistant lost its connection for several minutes, and the model run was killed. The code followed Anthropic's Python async tool loop tutorial for the Claude Messages API, which creates its client like this:

```python
client = anthropic.Anthropic(max_retries=10)
```

Ten retries, against the SDK default of 2, cover a short overload. They usually take under a minute, or longer if the API says how long to wait. Once the last retry fails, or the error is one that the SDK doesn't retry, the loop ends and its cleanup stops the running work.

Work that has to outlast such an outage needs extra code: catch overload and connection errors, then resend the request while calls are running, with a delay between attempts and a limit.